# Questions administrators ask about timing in console-managed Claude Code

These answers cover Claude Code in the terminal and VS Code for developers who are signed in to an organization managed from the Enterprise Admin Console.

**I saved a setting. When do developers get it?**
Anyone who starts Claude Code afterward gets it immediately, since settings are downloaded at every start. Open sessions recheck hourly and apply most changes in place.

**I edited the Model list two hours ago. Why does an open session still behave as before?**
The **Model list** is one of three exceptions to the hourly update. The others are the OpenTelemetry export and the connection, which is the provider or gateway on the **Connection** page. Changes to any of these take effect when the developer next starts Claude Code.

**Model requests go to our gateway. Does Claude Code still need to reach Anthropic?**
Yes. For a signed-in developer, startup fails when Claude Code can't contact Anthropic to download your settings.

**A developer is leaving. What do I revoke, and is it instant?**
Remove their provider or gateway access, and add the step for their sign-in method. Revoke sessions at the identity provider for in-app Workforce Identity sign-in, or for a gateway or Amazon Bedrock proxy reached through an identity provider. Revoke sessions in Microsoft Entra ID for in-app Entra ID sign-in. For in-app Google sign-in, remove the Google account's access to your project. The cutoff can lag: with a gateway, an Amazon Bedrock proxy, or in-app Workforce Identity or Entra ID sign-in, Claude Code can keep using a token it already has until the token expires.

**Does removing them from the organization stop an open session?**
No. That session can use your connection until the developer exits it.